A volunteer coordinator has a sign-up PDF with a surname box and an age tick box, and she wants to see how the answers get written down before the form is filled. The research-agent demo's pdf skill, in anthropics/claude-agent-sdk-demos, uses a file called `field_values.json`. Each entry has a `field_id` that must match the ID from `extract_form_field_info.py`, a `description`, a `page` that must match the page in field_info.json, and a `value`:

```
[
  {
    "field_id": "last_name",
    "description": "The user's last name",
    "page": 1,
    "value": "Simpson"
  },
  {
    "field_id": "Checkbox12",
    "description": "Checkbox to be checked if the user is 18 or over",
    "page": 1,
    "value": "/On"
  }
]
```

To check a checkbox, the value is that field's `checked_value`, here "/On". For a radio button group, it is one of the `value` entries in `radio_options`.